**Prompts that Claude Desktop shows for a new SSH host**

While setting up a remote machine for Claude Code in Claude Desktop, you might be asked for a password, a key passphrase, or a one-time code; that login prompt shows up when `ssh` requires it. You might also see `Connect to <host> for the first time?`, where the host key must be verified before **Trust and connect**, or `Connect to SSH host?`, where **Connect** is for trusted hosts only. These dialogs can follow selecting **Test connection** in the Add SSH connection dialog.